For Social Studies, the `k12-lesson-plan-creation` skill in Anthropic's k12-teacher-skills repository uses the Learning Commons Knowledge Graph to find the authoritative standard statement for the topic and grade band. This grounds the lesson in the actual standard rather than a paraphrase. Claude is told to put the verbatim statement in the lesson plan header under `**Standard:**` and to let it anchor the compelling question and the formative task.